Neither way of naming a host includes the other in a Claude Managed Agents (beta) cloud environment on `limited` networking. Writing `*.example.com` lets the sandbox contact `www.example.com`, `docs.example.com` and any other subdomain, but a request to plain `example.com` is not matched. Writing only `example.com` produces the reverse result, with the exact host open and `www.example.com` closed. An agent that needs the root site and its subdomains needs both patterns listed. These are the matching rules of the `allowed_hosts` field, which names the hosts the sandbox can reach.